**Is a subagent's tool list the final word?**

*My understanding is that a Claude Code subagent gets exactly what `tools` lists, minus whatever `disallowedTools` lists. Correct?*

There are exceptions in both directions. Listing a tool can't grant it if that tool isn't available to subagents. Claude Code always limits the resolved set to tools available to subagents, whatever `tools` says.

Going the other way, `SubagentHandback` can appear without your asking. This tool delivers a subagent's final report to whichever conversation receives that subagent's result, and the classifier reviews the report before delivery. It is provided only in auto mode, on Claude Code v2.1.271 or later, to most subagents other than forks. Under those conditions the subagent gets it even when you omit it from `tools` or name it in `disallowedTools`.